Two sides must know about a tool before your self-hosted sandbox can serve it in Claude Managed Agents (beta). The agent learns that the tool exists from a declaration, and the worker gets the code that runs it through registration. Declare first, by placing an entry of type `custom` in the agent's `tools`, then register the implementation with the worker. What pairs the declaration with the registered tool is a matching `name`.